A platform engineer named Tomás has to move an internal tool server to a different way of carrying its messages. His worry is that some behavior will be lost along the way, such as mid-request follow-up questions or the live feed of changes, so he starts a spreadsheet of which features each connection type supports.

For a server built on the Model Context Protocol (MCP), revision 2026-07-28, that spreadsheet has identical rows. A transport is the layer that carries JSON-RPC messages between client and server, and every MCP transport carries all of the core message patterns: Request and Response, Multi Round-Trip Requests, and Subscribe and Notify. Transports differ only in how messages are framed and delivered. Tomás can therefore compare his options on framing and delivery, and leave the question of pattern support off the list.